A design agency has several internal tools that call the Claude API, and a developer plans to treat the trace data in its observability platform as the official ledger of everything those tools consumed.

OpenTelemetry spans, the steps that make up a trace, are not a complete record of Claude API usage, for two reasons. Their delivery is best effort. A caller can also leave out a request's spans by turning off the sampled flag in its `traceparent` header, so a request can happen without appearing in the traces.

Spans remain useful for debugging failed or slow requests and for tracking token spend and latency. For the ledger, the developer turns to the Usage and Cost Analytics API, which also counts requests that have no spans, typically within 4 hours.